**Worked example: a nonconformance report with almost nothing connected**

Suppose an inspector pastes a finding and uploads a drawing, with no connector set up. The `ncr-writeup` skill in the Claude for Manufacturing plugin is designed to produce a nonconformance report (NCR) from those two inputs alone.

**The finding.** No inspection export exists, so the skill works from the description it was given, and any measurements are whatever the inspector reports. In this case the inspector wrote only "surface looks wrong." The skill treats that as subjective: it captures the wording as observed, sets the subjective flag, and notes that no measurable requirement was cited.

**The scope.** No lot was recorded for the part, so traceability is incomplete. The skill widens the suspect scope and explains in the NCR why the widening was necessary. Had an inspection export been supplied that was stale or did not cover the run, the skill would have said so at the top, because a containment scope computed from data that stops before the event is wrong in the dangerous direction.

**Stock on hand.** The consolidated dataset, the plant's joined workbook, has no `inventory` tab. The skill does not conclude that zero parts are on hand. It asks where the parts are one location at a time, or reads the ERP or an inventory export where one is available, and records every answer as unverified until confirmed.

**Shipments.** The ERP (NetSuite or Infor M3) is also out of reach. A workbook could cover on-hand quantities without the ERP, but never in-transit or at-customer quantities. The skill asks about shipments and records both of those locations as unverified until confirmed.